**How does a self-hosted Claude Managed Agents server on Kubernetes authenticate its calls to the model? Where do I paste my key?**

The server makes model calls with a Claude API key, and you can use another inference provider instead. With a Claude API key, first put it in a local file named `secrets.env` as `UPSTREAM_KEY`, replacing the `sk-ant-...` placeholder in an editor. The file is restricted with `chmod 600 secrets.env`.

The key then moves into the Secret `cma-server-upstream`, in the namespace `cma-server`, under the name `ANTHROPIC_API_KEY`:

```bash
source secrets.env
kubectl -n cma-server create secret generic cma-server-upstream --from-env-file=/dev/stdin <<EOF
ANTHROPIC_API_KEY=$UPSTREAM_KEY
EOF
```

The file is temporary. Delete `secrets.env` once all of the server's Secrets exist.